**"Pause memory" and "Reset memory" in Claude's legacy memory**

"Pause memory" and "Reset memory" are the two options shown when a user clicks the memory toggle to disable Claude's legacy memory, which a small number of Team and Enterprise organizations still use. Pause memory keeps what Claude already remembers, but Claude neither uses it nor creates new memories, and conversations held during the pause are not summarized into memory after the feature is turned back on. Reset memory permanently deletes all memories, project memories included. It cannot be undone, and Claude starts from scratch when memory is re-enabled.